Enabling `async_tools` on a scheduled deployment, which runs a Claude Managed Agents (beta) agent on a cron schedule, prompts the API to check the models that the agent uses. The check runs again whenever the deployment's agent is changed while async tools remain on. In either case, a model without async tool support causes the request to fail with a 400 error.